A bookkeeping service already has thousands of customers who registered by email. Tomasz, its lead engineer, worries that a customer who adds the company's connector in Claude and logs in with a Claude account will get an empty duplicate account. He would also like the dashboard to greet people by name.

With signing in with Claude (in beta, for remote connectors with a Verified listing), scopes decide what the ID token from `auth.claude.com` carries. Requesting the `email` scope brings the person's email address, and Tomasz uses it together with the `email_verified` claim to match an existing account. Requesting the `profile` scope brings the name, but only if the Claude account has one. His greeting code therefore has to handle a token with no name in it, even when his OAuth app asked for `profile`.